# Four wrong assumptions about MCP tunnels in Claude Enterprise

An MCP tunnel connects a Model Context Protocol (MCP) server inside a private network to claude.ai, where members use it as a custom connector. A small set of containers, the tunnel stack, runs in your network and carries the traffic. These beliefs about the feature are mistaken.

**"We have the Enterprise plan, so tunnels are ready to use."** Claude Enterprise is required, and no other plan offers MCP tunnels in claude.ai, but the plan is only the first condition. Anthropic enables tunnels one organization at a time, after you ask your Anthropic account team, and nobody in the organization can switch them on from claude.ai. Some compliance configurations, the HIPAA configuration among them, exclude tunnels altogether.

**"The connector URL looks like a normal web address, so I can open it in a browser."** A URL such as `https://docs.abc123.tunnel.anthropic.com/mcp` sits on the tunnel domain, and Claude is the one caller that can send requests there. Neither a browser nor `curl` is a valid test. Run the test from Claude.

**"Our hosts reach the internet through a proxy, so the stack can't work."** An HTTP forward proxy, a server that relays outgoing requests on behalf of internal hosts, is a supported path from the tunnel stack to Anthropic.

**"Nothing in the install depends on a beta."** The `setup` component creates the server certificate for `mcp-proxy`, the stack's request router, along with the certificate authority (CA) that signs it. `setup` uses the tunnel certificate API, and that API is in beta. The exception is an install for which you bring your own certificates.